A startup founder has a four-part spoken video in progress with auto mode on, and she is in a hurry. She wonders why the work is designed to pause after only the first part is done.

The QuickDesign skill's UGC video pipeline (quickdesign plugin in anthropics/claude-plugins-community) sets a hard-stop visual-approval gate for multi-segment plans. After Segment 1 renders, Claude is told not to proceed to audio extraction or to Segments 2..N, meaning all the later segments.

The reason is cost. Voice continuity locks Segment 1's audio into every later segment, so a wrong voice, a wrong avatar identity, a mispronounced word or off-brand framing would multiply the wasted spend by N, the number of segments. The gate is not compressed in auto mode, because that multiplier is the same however patient the user is. Single-segment plans skip the gate, but the founder's four-part plan does not.